Halfway through a session, an interactive-fiction game needs to tell Claude that the story has entered a new chapter with new rules, and to raise reasoning depth for a puzzle scene. The developer rewrites the system prompt and bumps the request's top-level `effort`. Both moves invalidate the prompt cache that holds the long story so far.

Claude Platform offers a cache-preserving form for each change. New instructions can travel as a mid-conversation system message, placed in `messages`, while the original system prompt stays untouched. A different effort level can be set through per-message effort, which is in beta, while top-level `effort` keeps its value.

The developer should check which Claude models support each form, separately for each one, and confirm that the model running the game is among them before relying on it.